Step 3 of the DCF command, part of the financial-analysis plugin in Anthropic's anthropics/financial-services repository, hands model construction to the dcf-model skill. Claude is instructed to gather historical financials and market data, build revenue projections in Bear, Base and Bull cases, and model operating expenses and free cash flow (FCF). It next calculates WACC (weighted average cost of capital) using CAPM (the capital asset pricing model), discounts the cash flows and calculates terminal value, and bridges to equity value and an implied share price.